**Q: Can I limit which tools a Claude Code slash command gets to use? I believe there's a frontmatter setting for it.**

There is: the field is `allowed-tools`. It goes in the YAML frontmatter at the top of the command's Markdown file and restricts tool access. The command-development skill in Anthropic's plugin-dev toolkit gives `Read, Bash(git:*)` as an example value:

```markdown
---
description: Brief description
allowed-tools: Read, Bash(git:*)
---
```

The skill's "Show Git status" example, which runs `git status` and `git log --oneline -5`, sets `allowed-tools: Bash(git:*)`. Its summary of best practices recommends minimal tools, meaning the most restrictive `allowed-tools` value.